**Two different refusals that look the same**

Diego, an on-call engineer at a travel company, tries to permanently shut off a Claude API key and gets back HTTP 403. His monitoring records only the status number, so he can't tell which refusal he hit.

The status alone isn't enough for Revoke API Key, the beta organization endpoint `POST /v1/organizations/api_keys/{api_key_id}/revoke`. Its two specific error codes, `api_key_requester_unconfirmed` and `sandbox_egress_restricted`, share status 403. The code that separates them is in the response body, at this path:

```
error.details.error_code
```

That means the `error` object, then its `details` object, then the `error_code` value. Diego updates his logging to capture the body and record that value next to the status. The next time a revoke call is refused, his log shows which of the two codes came back, when one of them is present.